**Changing or turning off retries in the Anthropic Go SDK**

*I want no automatic retries on my client in general, but one Claude API call should try harder. Do I need two clients?*

One client is enough. `option.WithMaxRetries()` works both on the client and on a single request. The Anthropic Go SDK's default is 2. Passing `0` to `anthropic.NewClient` switches retries off for all requests, and passing the option after the params overrides that setting for one call:

```go
client := anthropic.NewClient(
	option.WithMaxRetries(0), // default is 2
)

message, err := client.Messages.New(
	context.TODO(),
	anthropic.MessageNewParams{
		MaxTokens: 1024,
		Messages: []anthropic.MessageParam{
			anthropic.NewUserMessage(anthropic.NewTextBlock("What is a quaternion?")),
		},
		Model: anthropic.ModelClaudeOpus5_6,
	},
	option.WithMaxRetries(5),
)
```

This request allows five retries, while other requests on the client get none. The option comes from `github.com/anthropics/anthropic-sdk-go/v2/option`.